**Is switching to `closed` just a harmless `helm upgrade`?**

*In my experience a Helm values change rolls out without data loss. Same for setting `egress.mode: closed` on self-hosted Claude Managed Agents?*

On an existing Kubernetes install, no: the change permanently deletes every session's `/workspace` files, finished sessions included. Let running sessions finish, copy the files you need, and remove the sandboxes of earlier sessions. Then run:

```bash
helm upgrade cma kubernetes/chart --namespace cma -f cma-values.yaml --wait
```

On a first install, put the `closed` egress block in `cma-values.yaml` and install the sandbox chart as usual:

```bash
helm install cma kubernetes/chart --namespace cma -f cma-values.yaml --wait
```

On Azure Kubernetes Service (AKS), meet the extra requirements for `closed` mode before you apply it.